Two engineers give the Claude Code self-hosted runner a 30-day session limit and see different results. On Bao's laptop the runner won't start, while on Elena's cluster it comes up normally.

```bash
# Bao: flag, in minutes
--kill-session-after-min 43200

# Elena: environment variable, in milliseconds
SELF_HOSTED_RUNNER_MAX_LIFETIME_MS=2592000000
```

The runner executes cloud sessions on a company's own hosts, in public beta on Team and Enterprise plans, and it handles an oversized duration according to where the value came from. A flag that overruns its cap makes startup fail with an error; `--*-min` flags cap at 10080 minutes, 7 days. An environment variable isn't rejected. The runner clamps it to the runtime's 32-bit timer ceiling of roughly 24.85 days, so Elena's limit is shorter than the 30 days she wrote. If both forms are set, the flag takes precedence.